**No need to open a terminal window with the mouse**

To rename exported files, an agent at an architecture firm clicks open a terminal on screen and types commands into it, one screenshot at a time. It also has no way to fetch a project code from the firm's database. The developer assumes that desktop control has to be the only tool in the request.

On the Claude API it doesn't. Other tools go in the same `tools` array as the computer use entry, `{"type": "computer_toolset_20260801"}`. The bash tool can handle the shell commands, the text editor tool can handle file edits, and a custom tool definition can expose the project lookup. Claude Opus 5.5 marks desktop actions with `"toolset_name": "computer"`, so the application should dispatch on `toolset_name` and `name` together, because a custom tool may share a member's name. No other tool in that request may be named `computer`.